Zero search results was the goal a junior engineer set after upgrading a ski resort's snow-report generator to the `anthropic` Python SDK 1.x. He repeats the text searches used to find old 0.x patterns, still gets a dozen matches, and starts to rewrite them all.

Some matches are legitimate and should stay. Three typical kinds:

- Unrelated `httpx` use. The SDK's HTTP layer moved to `httpx2`, but code that fetches a weather feed with `httpx` and never exchanges objects with the SDK is unaffected.
- `Raw*` names, meaning identifiers that begin with `Raw`.
- Helper arguments that pass a model class as `output_format`, which remain valid:

```python
client.beta.messages.parse(..., output_format=Order)
```

The standard for a finished upgrade is that every remaining match has a reason, written down in the upgrade report. A match with no such reason still needs attention.